`read:rbac_groups` is the scope on an Enterprise Admin API key that permits `GET /v1/organizations/rbac_groups`, the call that lists a Claude Enterprise's groups. Both enterprise-created (`direct`) and identity-provider-managed (`scim`) groups come back. The response holds `data`, `has_more` and `next_page`, and each entry in `data` looks like this:

```json
{
  "type": "rbac_group",
  "id": "rbac_group_01UvWxYzAbCdEfGhIjKlMn",
  "name": "Engineering",
  "source_type": "direct",
  "role_ids": ["rbac_role_01CdEfGhIjKlMnOpQrStUv"],
  "created_at": "2026-03-18T10:01:42Z",
  "updated_at": "2026-05-02T08:55:09Z"
}
```